**Glossary for upgrading self-hosted Claude Managed Agents to release 0.20.0**

**Database dump.** The output of `pg_dump -Fc`, taken after running work is stopped and before the new release starts. Every session's history appears in it as plain text, so the dump is piped directly into the `age` encryption tool with `age -r "$(cat cma-backup.agepub)"`. Kubernetes and Docker Compose deployments both run `set -o pipefail` ahead of that pipeline.

**Backup key.** The `age` key pair that protects the dump. An operator who lacks one generates it with `age` 1.4.0 or later:

```bash
age-keygen -o cma-backup.agekey
age-keygen -y cma-backup.agekey > cma-backup.agepub
```

**Private key (`cma-backup.agekey`).** The half that a restore requires. It belongs in a different place from the backups.

**Public key (`cma-backup.agepub`).** The half that the backup command reads, so it remains in the current directory.

**Encryption key.** The server setting `CMA_STORE__CREDENTIALS_ENCRYPTION_KEY`, which is separate from the backup key.

**Signing key.** A key that gets replaced during the upgrade under one condition: the encryption key was rotated at some point because it might have leaked. The replacement comes immediately after the backup and before the new release is started.

**Migration.** A change to the database schema that can't be undone. A patch release, in which only the third number changes, has none, and its backup can be skipped.

**Server chart (`kubernetes/server/chart`).** The Helm chart that a Kubernetes deployment upgrades first. Its new release migrates the database and then starts the server.

**Sandbox chart (`kubernetes/chart`).** The Helm chart that is upgraded only once the server chart's upgrade has succeeded. It starts the dispatcher again.

**Dispatcher.** The Kubernetes component that manages sandboxes.

**Port forward.** A `kubectl port-forward` command that some operators use to reach the server. It has to be restarted after the two charts are upgraded.